# The task and its states in SEP-1686

In the Model Context Protocol proposal SEP-1686 (Tasks, created 2025-10-20), a task represents the execution state of a request. The proposal survives as a historical record of the experimental tasks feature that shipped in the `2025-11-25` specification, and later protocol changes are not reflected in it.

Four pieces of metadata describe a task. `taskId` identifies it uniquely. `status` gives its current state of execution. `keepAlive` is the number of milliseconds that results stay available after completion, and `pollFrequency` is the suggested number of milliseconds between status checks.

The status takes one of seven values. The requestor is the party that sent the request, and the receiver is the party running it.

| Status | Meaning |
| - | - |
| `submitted` | Received and queued for execution |
| `working` | Currently being processed |
| `input_required` | Waiting on additional input from the requestor |
| `completed` | Finished successfully, with results available |
| `failed` | The task lifecycle hit an error |
| `cancelled` | Cancelled before completion |
| `unknown` | Terminal fallback for unexpected error conditions |

Two of these values need care. `failed` is defined as an error in the task lifecycle itself, unrelated to the logic of the associated request. `unknown` applies when something unexpected happens and the receiver cannot determine what state the task is really in. It is terminal, so the task does not move on from it.

Only `completed` leads to a result. A requestor passes the `taskId` string to `tasks/result` and receives whatever structure the original request type would have returned without task augmentation. A task wrapping `tools/call`, for instance, yields a `CallToolResult`.